Receptionists at a veterinary clinic type requests into a form, and the developer behind their booking software needs each request to reach an agent whose working session already exists. In Claude Managed Agents, an instruction travels as a `user.message` event sent to the session. The PHP SDK call sits under the `beta` namespace:

```php
$client->beta->sessions->events->send(
    $session->id,
    events: [
        [
            'type' => 'user.message',
            'content' => [['type' => 'text', 'text' => 'Draft next week\'s vaccination reminders']],
        ],
    ],
);
```

The session ID goes first. The named argument `events` is an array of event objects, so even one message is wrapped in an outer array. Inside the event, `content` is itself an array of blocks, here a single `text` block. To watch the agent's response live, the developer opens the session's event stream before this call, since the stream delivers only events that happen after it opens.